An email address can be passed by position, with no label naming it as an identity:

```
Downloader("Acme", address)
```

To catch such calls, Claude Code's privacy mod matches site words: `sec.gov`, `sec_edgar`, `edgartools`, `browse-edgar`, `import edgar` and `from edgar import`. Plain `edgar` is left out because it may be someone's name or home folder. These site words sit beside `set_identity`, `--identity`, `mailto=` and `identity=`, the last of which also matches `EDGAR_IDENTITY=`, in the list called `IDENTITY_WORD`.